Every incoming comment on a gardening forum gets a one-word label: question, tip, or spam. The moderator's script calls Claude Sonnet 5 and begs it in the prompt to "answer immediately without deliberating."

The Messages API has a switch for this. Sonnet 5 uses adaptive thinking by default, and the `"disabled"` type turns thinking off. It takes no other fields.

```json
{
  "model": "claude-sonnet-5",
  "thinking": {"type": "disabled"}
}
```

The same setting works on Claude Opus 4.8, Opus 4.7, Opus 4.6, Sonnet 4.6, Opus 4.5, and Haiku 4.5. Claude Haiku 5.5 and Claude Opus 5 accept it with a condition on effort, the `output_config.effort` setting for how much work goes into the response: `low`, `medium`, and `high` work, while `xhigh` and `max` return a 400 error.